Priya builds mobile games with one collaborator, and she wants the two of them to message her Claude Code bot privately on Discord while strangers are handled some other way. Two keys in the Discord plugin's `~/.claude/channels/discord/access.json` cover this.

The top-level `allowFrom` is an array of the users allowed to DM the bot. Each entry is a snowflake, Discord's permanent numeric user ID, written as a string. Usernames can change, but snowflakes cannot. `dmPolicy` sets what happens to DMs from anyone missing from that list:

```jsonc
{
  "dmPolicy": "pairing",
  "allowFrom": ["184695080709324800"]
}
```

With `"pairing"`, an unlisted sender gets a code and the message is dropped until Priya approves it. Once both IDs are listed, `/discord:access policy allowlist` drops unlisted senders silently. She can add an ID directly with `/discord:access allow 184695080709324800`.